**I've built Claude Code plugins before. My guess is that Cowork uses the same schema, just with a different audience. Fair?**

Your guess holds. The plugin schema for Claude Cowork is shared with Claude Code's plugin system. The difference, as Anthropic's create-cowork-plugin skill points out, is that Cowork is a desktop app for doing knowledge work, and the component types do not get equal use there. The skill notes that Cowork users will usually find skills the most useful. It marks agents as uncommonly used in Cowork and hooks as rarely used, although both remain part of the schema.